Seed catalogs, soil reports and weather notes feed a farm co-op's monthly advice letters, and the developer wants a cheaper way to generate them, given that no one reads them until mailing day. The Message Batches API suits work that can wait, and it charges 50 percent of the standard Claude API price for all usage.

Batch rates are listed per model in dollars per MTok, where MTok stands for one million tokens. For every listed model, the batch output rate is five times the batch input rate. Claude Sonnet 5.6, for instance, costs $1 / MTok input and $5 / MTok output in batches. A run with 5 million input tokens and 1 million output tokens costs $5 plus $5, so the letters Claude writes weigh as much on the bill as source material five times their size.